# Style guide: wording error messages in an admin tool built on the Claude Tag API

An internal tool that calls the Claude Tag API (beta, Claude Enterprise organizations only) has to turn HTTP failures into text that an administrator can act on. These entries cover `400`, `401` and `403`.

**`401`**
Write: "The `x-api-key` header is missing, or the key wasn't recognized. Configure an Enterprise Admin API key."
Avoid mentioning scopes here, because a scope problem returns `403`.

**`403` with an error code**
Show the value of `error.details.error_code`. It identifies an access error, caused by the kind of key, its scopes, or a change that the organization can't make.

**`403` without a code**
Offer both known causes: "If this request came from a Claude sandbox with restricted network access, send it from outside the sandbox. If your organization uses a customer-managed encryption key (CMEK), ask your Anthropic account team which restrictions on Bundle changes apply."
Show this text on read-only screens as well. Under CMEK, a request for the repositories, plugins, credentials or domain entries of a Claude Tag Bundle can return `403` even when it only reads.

**`400` without a code**
Pass the API's message through, since it names what to correct. Don't label every case a typo: the input may be invalid, or the operation may not apply to this channel, workspace, Bundle or organization. On Bundle forms, add a hint beside the field:

- Plugins: "Each added entry must be a plugin ID."
- Repositories: "Use one of the accepted repository entry forms."

An unknown field in a plugins request also returns this `400`. The tool builds that request, so its message should send the problem to the tool's developers.